Priya, a backend engineer new to a small team, has cloned a chat-window spreadsheet analyst and wants to know which folders she should read to understand the app and which came from somewhere else. The project is the assistant-ui × Claude Managed Agents quickstart, at `managed-agents/assistant-ui` in the GitHub repository anthropics/claude-quickstarts.

Its `components/NOTICE.md` answers her question. These paths are third-party assistant-ui copy-in components, meaning interface code that assistant-ui's tooling adds directly into an app:

- `components/assistant-ui/`
- `components/ui/`
- `components/icons/`
- `hooks/`
- `lib/utils.ts`

assistant-ui is the whole frontend of this quickstart: the composer, the thread, the sidebar and the tool cards. Priya can set those four directories and that one file aside as assistant-ui's code. The notice names the quickstart's own code separately as `app/`, `lib/`, `setup/` and `components/tool-uis/`.